A new contracting officer is filling out a form and gets stuck on one line. He keeps searching for proof that the AI model itself holds a federal security certificate, and he cannot find it.

Anthropic explains that the question is aimed at the wrong layer. FedRAMP and DoD Impact Levels are certifications for cloud services: IaaS, PaaS and SaaS (infrastructure, platform and software as a service). AI models, in Anthropic's words, "are software components, not cloud services." Claude models deploy within authorized environments, and customers maintain their compliance posture through the hosting platform. He should therefore ask which service hosts the model. Claude for Government, Amazon Bedrock in AWS GovCloud and Google Vertex with Assured Workloads are all FedRAMP High. Anthropic's article "Are Claude's models FedRAMP authorized?" covers the topic further.